## Labeling a file-saving connector tool

When a Claude connector's tool stores a user's uploaded file, such as a PDF placed in a folder, its definition should give it a title, state that it isn't read-only, and flag it as destructive. In the MCP tool definition, those become `title`, `readOnlyHint` set to `false`, and `destructiveHint` set to `true`, all within `annotations`. This excerpt leaves out `inputSchema`:

```json
{
  "name": "save_to_folder",
  "description": "Save a file to a folder",
  "annotations": { "title": "Save to folder", "readOnlyHint": false, "destructiveHint": true }
}
```

Uploads to the tool use the experimental `io.modelcontextprotocol/files` extension.